**When do the TypeScript Bedrock and Vertex packages switch licenses?**

I heard the Claude SDKs go from MIT to Apache 2.0 with API version `2026-10-21`. We depend on `@anthropic-ai/bedrock-sdk` and `@anthropic-ai/vertex-sdk`. Which version of those has the new license?

**Answer:** Each TypeScript platform package changes from the MIT License to the Apache License, Version 2.0 in its own 1.0.0 release. That applies to these five:

- `@anthropic-ai/bedrock-sdk`
- `@anthropic-ai/vertex-sdk`
- `@anthropic-ai/foundry-sdk`
- `@anthropic-ai/aws-sdk`
- `@anthropic-ai/google-cloud-sdk`

Their earlier versions remain MIT. Their v1 releases need v1 of `@anthropic-ai/sdk`, so move them in the same upgrade, and update the license entries if you track them.